**`disable_parallel_tool_use` in the MCP sampling `ToolChoice`: removed**

`disable_parallel_tool_use?: boolean` was a flag in the `ToolChoice` interface that SEP-1577 (created 2025-09-30) defined for Model Context Protocol (MCP) sampling. A Nov 10 update removed it, because the Gemini API at that time could not disable parallel tool calls. With the flag in place, the result would have been unexpected multiple tool calls or, under another implementation, failures and costly retries until a single call came out. SEP-1577 is a Final historical record; the current specification is authoritative.

```typescript
interface ToolChoice {
  mode?: "auto" | "required" | "none";
  // disable_parallel_tool_use?: boolean; // Update (Nov 10): removed
}
```